Waybill.ge gives Claude a way to answer questions about three areas of a Georgian company's operations: accounting kept in Balance.ge or 1C (OneSoft), deliveries made through QuickShipper, and vehicles in GeoNav. These questions are read-only. Users of the plugin, which is listed in the Claude marketplace, ask them in plain language.